`gh api` can work in Claude Code sessions behind the self-hosted Agent Proxy (public beta) once a saved **Bearer** credential for `api.github.com` is in a bundle that applies to them. Install the GitHub CLI in the runner image, then set a placeholder token in the runner's environment:

```
GH_TOKEN=unused
```

The placeholder is there because `gh` needs a token to start. The access itself comes from the saved credential.